**Which checks does binder-gauntlet want repeated each design round, and why not save them for the end?**

At every selection or refinement round, the skill tells Claude to run the cheap checks on the shortlist to decide what to keep, drop, mutate or redesign. These are sequence liabilities (above all labile motifs inside the interface), A280 measurability, pI and charge patches, hydrophobic patch on the free (non-interface) face, low-complexity or poly-residue runs, a self-association co-fold and designability/sequence recovery. The current top N also get an out-of-objective re-prediction with pose agreement, a monomer refold and the partner-superposition blocker test. Binder-gauntlet's reasoning is that a liability found in a final candidate costs a redesign or a caveat, while the same liability found at round one costs nothing.